Working late on a plant nursery's stock-planning agent, a developer copies a `curl` example from a general guide, exports her server's key, and is about to press Enter. The URL in the example starts with `https://api.anthropic.com`.

Her agent runs on a self-hosted Claude Managed Agents server, so that host is the wrong destination. A request sent there carries her single sign-on token or her server's API key to Anthropic. Every example followed against a self-hosted server should go to `$ANTHROPIC_BASE_URL`, in a terminal that points at that server. A request for her own server has this form:

```bash
curl "$ANTHROPIC_BASE_URL/v1/agents/agent_local_011CYm1BLqPXpQRk5khsSXrs/unpause" \
  -sS \
  --fail-with-body \
  -X POST \
  -H "x-api-key: $ANTHROPIC_API_KEY" \
  -H "anthropic-version: 2026-10-21" \
  -H "anthropic-beta: managed-agents-2026-04-01"
```

She makes the same swap in examples for updating, archiving, or listing sessions.